**Seems most flexible to let Claude call every tool both directly and from code. Any reason not to do that across the board?**

It's permitted, but picking one mode per tool is the recommended setup. With programmatic tool calling on the Claude API, a tool's `allowed_callers` field says where it can be called from: `["direct"]` for traditional calls, `["code_execution_20260120"]` for calls from Claude's code in a code execution container, or `["direct", "code_execution_20260120"]` for either.

A single value gives Claude clearer guidance on how best to use the tool, so choose `["direct"]` or `["code_execution_20260120"]` for each one. For example, a database query tool whose rows should be filtered or aggregated before reaching Claude's context suits `["code_execution_20260120"]`.